**`handleBreakoutError`: the error-handling pattern for Zoom breakout rooms**

`handleBreakoutError` is the example function that the Zoom plugin's breakout-rooms reference (anthropics/knowledge-work-plugins) uses to show error handling for Zoom Web SDK breakout rooms. It works in two steps. A `switch` on `error.method` picks out the SDK method that failed, and within each case `error.errorMessage.includes()` tests the error text to decide which message the user sees.

```javascript
function handleBreakoutError(error) {
  switch (error.method) {
    case 'createBreakoutRoom':
      if (error.errorMessage.includes('not support')) {
        alert('Breakout rooms not enabled for this meeting');
      }
      break;
    case 'assignUserToBreakoutRoom':
      if (error.errorMessage.includes('not host')) {
        alert('Only host/co-host can assign participants');
      }
      break;
  }
}
```